Nobody at the public library's systems office remembers how many setups the departed intern made for the cataloguing agent, or what is in them. The new developer wants to take stock, fix one and add another. In Claude Managed Agents (beta) these setups are environments, and four endpoints cover the job:

```
GET  /v1/environments                    ListEnvironments
GET  /v1/environments/{environment_id}   GetEnvironment
POST /v1/environments/{environment_id}   UpdateEnvironment
POST /v1/environments                    CreateEnvironment
```

She starts with ListEnvironments, reads the details of each with GetEnvironment, and sends her change as a `POST` to the same path she just read. A `POST` without an ID makes a new environment instead of editing one. All four requests need an API key, an `anthropic-version` header such as `2026-10-21`, and `anthropic-beta: managed-agents-2026-04-01`.